A cloud engineer reading through the archived anthropics/riv2025-long-horizon-coding-agent-demo repository wants to stand up its AWS stack with a few settings changed, without editing the TypeScript that defines it. The repository holds the long-horizon coding agent demo built for AWS re:Invent 2025, and its infrastructure is written in AWS CDK.

The stack reads its settings from CDK context variables, which are overridden at deploy time in this form:

```bash
cdk deploy -c key=value
```

Six variables exist: `projectName`, `environment`, `vpcId`, `agentCoreRoleName`, `agentRuntimeId` and `logRetentionDays`. The project's Developer Onboarding Guide nevertheless says to always use `make deploy-infra`, because that target passes the correct `vpcId` and `agentCoreRoleName` automatically. The repository is no longer maintained and is provided as-is for reference.